# Design note: a streaming chat window that survives a model handoff

**Context.** Our writing assistant calls `claude-opus-5-5` on the Claude API and displays each reply while it is being generated. When a safety classifier refuses a request, we want another model to try before the user sees a refusal.

**Mechanism.** We are adopting server-side fallback, which is in beta on the Claude API and on Claude Models on Google Cloud (Anthropic managed). The API reruns a refused request on a different model and sends back a single response. A safety classifier refusal is the only event that starts this retry. Every request that should be covered must carry the `fallbacks` field, because the `server-side-fallback-2026-07-01` beta changes nothing by itself.

**Streaming.** The feature handles streamed and non-streamed requests alike, so the chat window keeps its live output. It has three jobs:

1. Render text as it arrives.
2. Put a visible marker at the point where another model takes over.
3. Determine which model answered, and label the reply with it.

**Constraints.**

- `max_tokens` caps the output of each attempt separately, so a whole stream can run longer than that value.
- With structured outputs, a refusal partway through a stream can leave unfinished JSON ahead of the `fallback` block. A parser should read the last `text` block.
- The tool runner works with `fallbacks` when the request isn't streamed, but a stream can fail after a fallback. Our tool runner path stays non-streaming.
- A refusal can still reach the user. With `"default"` routing, where the refusal's category selects the model, routing goes one level deep, and a second refusal becomes the response. The window needs a refusal state.